At a logistics company, a dispatcher receives a replacement Windows PC. His colleagues sign in to Claude Desktop on 3P through the Windows account picker, but his machine reports "The OS identity broker is unavailable." The help desk technician wonders which component he forgot to install.

On Windows, the OS identity broker, meaning the operating system's built-in Microsoft sign-in component, is Web Account Manager (WAM), and it ships with Windows 10 and later. Claude Desktop on 3P shows this error when the device falls short of what the broker requires for a Microsoft Entra ID sign-in.

For a Windows PC, the technician should confirm that the device is Microsoft Entra joined or Entra registered. The macOS checks for the same error, Intune Company Portal and the Enterprise SSO configuration profile, are a separate list for Macs.